The Tasks tab in the Claude Duet (research preview) phone app shows what Claude Duet, a proactive agent, is working on, and it highlights the tasks that need your input. When Claude Duet can see that a task is over, it can close the task for you. If it closes one too soon, you can reopen it.